Running Claude Code on Amazon Bedrock, or with `DISABLE_TELEMETRY` set, means it doesn't fetch feature flags. In that situation Claude makes WebFetch calls on its own rather than delegating them. The same holds for connections through an LLM gateway from Claude Code v2.1.330 onward, and for users who disabled the delegation themselves. These are examples of setups, not a complete list, in which the `web-fetch` subagent isn't active.